**True or false: five claims about Claude Opus 5.6 requests**

Test each claim before reading its answer.

**1. "A conversation begun on Claude Sonnet 5.6 loses its reasoning when it moves to Claude Opus 5.6."**
False. Thinking blocks hold the model's reasoning, and Claude Opus 5.6 reads the ones produced by Claude Sonnet 5.6, Claude Fable 5.2, and Claude Mythos 5.2. A conversation coming from any of them, or from Claude Opus 5.5, keeps its reasoning. Claude Opus 5.5 is the model that can't read blocks from those three.

**2. "A request with 100 strict tools is within the tool count that Claude Opus 5.6 allows."**
True. Schema complexity limits are higher on Claude Opus 5.6, which allows 256 strict tools in a request. The same 100 tools exceed the 20 that Claude Opus 5.5 allows.

**3. "`display: "titles"` adds titles on top of the thinking summary."**
False. Thinking titles, the short streamed lines that say what Claude Opus 5.6 is working on, take the place of the summary. They let an interface show progress, and they are in beta on Claude 4 and later models.

**4. "Omitting the system prompt keeps the writing-speed note away from Claude Opus 5.6."**
False. The API inserts a brief note stating the model's approximate writing speed, which Claude Opus 5.6 uses for rough time estimates. The model gets it even with no system prompt, and no request parameter removes it.

**5. "Because the writing-speed note is unbilled, it takes up no room."**
False. You aren't charged for its text, yet it counts toward the context window and any task budget. Claude Opus 5.6 might also repeat the note or mention its speed.